**Q: My Android app will use its own custom meeting interface with the Zoom Meeting SDK. I assume I should skip the default UI entirely and test with my custom one from the start. Right?**

No, the Zoom plugin for Claude advises the opposite order. Its Android Meeting SDK reference, `skills/meeting-sdk/references/android.md` in Anthropic's `knowledge-work-plugins` repository, opens its practical guidance with this line: "Verify you can join a meeting with default UI first." Custom UI versus default UI is one of the common forum questions that the same file lists, but the first check it recommends is a successful join using the default interface. Confirm that the join works there before moving on to your custom interface.